A bank's cloud engineer is preparing storage for a vendor's research assistant, which runs Claude on Amazon Bedrock. The bank will own the S3 bucket and KMS key where retained conversations land. Reaching the source-account condition in the policies, the engineer starts typing the bank's own account number, since the resources live there.

That is the wrong value for Enterprise Frontier Safeguards (EFS), the feature that keeps retained prompts and responses in storage the customer controls. In this arrangement the vendor is the platform, the company serving Claude, and the bank is the end customer. On Amazon Bedrock, `aws:SourceAccount` must be the platform's AWS account ID, not the end customer's.

The setting appears in two places: the bucket policy and the key policy. The engineer should ask the vendor for its platform AWS account ID and enter it for `aws:SourceAccount` in both.